**Unsure whether a tool definition was already sent**

After a failed request, a client may lose track of whether it already appended the system message defining `db_query`. It can send the definition again without harm: on the Claude Messages API, a second copy that matches the first leaves the tool unchanged. The copy has to be identical, since a modified definition with the same name counts as a replacement. The behavior belongs to `tool_definition` objects inside `tool_addition` blocks, which are in beta and require the `inline-tools-2026-09-15` header.